The maker of a board-game rules referee notices that some Claude API responses report more tokens written to the prompt cache than her markers should produce. She has been guessing at the origin by subtracting token counts in a spreadsheet.

The response already splits the figure. `cache_creation_input_tokens` is the total written to cache on that request, and `usage.cache_creation` breaks it down by TTL, the lifetime of the cache entry:

- `ephemeral_5m_input_tokens` for 5-minute writes;
- `ephemeral_1h_input_tokens` for 1-hour writes.

Logging both fields shows which kind of write accounts for the surprise. One known source of unmarked 5-minute writes is server tools: when a request already uses caching, tools such as web search automatically insert a 5-minute cache write after tool results. That is expected behavior and does not mean the cache was invalidated.